Maya runs a bookkeeping assistant for small restaurants on a server she patches, restarts and monitors herself. She built it with the Claude Agent SDK, and she would like to stop hosting the agent loop without relearning how agents work.

Claude Managed Agents, which is in beta (beta header `managed-agents-2026-04-01`), fits this goal. It works with the same three concepts she already uses in the Agent SDK: agents, tools and sessions. What differs is where the work happens. The Agent SDK runs in a process the developer operates, while Managed Agents runs in Anthropic's infrastructure.

Because the concepts carry over, most of Maya's migration is translation: she takes each SDK configuration object and finds its API-side equivalent. Her `ClaudeAgentOptions(...)` becomes an agent created with `client.beta.agents.create(...)`, and her `ClaudeSDKClient(...)` block becomes a session created with `client.beta.sessions.create(...)`, where she sends and receives events.